At month's end, Tomasz, a payroll clerk at a repair firm, has to reconcile how long each crew member worked against what they wrote up after their site visits. His company keeps these records in Techpool and has the Techpool plugin from the Claude marketplace. He wants to know whether questions like his are what the plugin was built to handle.

The relevant part is the skill named `techpool`, one of the plugin's components. Its description gives the purpose as: "Work in a company's Techpool account (field service operations) through the Techpool MCP server." It also says when the skill applies, telling Claude to use it when the user asks about topics such as field work reports or service reports, timesheets and hours, or technicians. Tomasz's questions about hours, visit reports and particular technicians all fall among those named topics.